**Worked Example: One Reorder List, Several Output Preferences**

Suppose a shop owner asks a skill in Anthropic's small-business plugin for a reorder list laid out as a table. The plugin's artifact style guide makes the result depend on the owner's stored output preference. The cases below trace that one list through each setting.

With the default, `visual artifacts`, the skill publishes an artifact, the house-style HTML page. It may have written an .html file to get there, but that file is scaffolding, so the skill does not attach it or offer it for download. An owner holding both would have to work out which is real, and the answer is always the artifact. If the skill already promised an XLSX workbook, that genuinely different format could ship alongside, as could a promised DOCX redline or PDF packet.

With `docx` or `md`, the list arrives as a DOCX document or a markdown file in place of the page, and the skill says the preference is the reason.

Under `notion`, the skill names the destination in the owner's chosen workspace location before creating the page, because creation is a write, and it never overwrites an existing page. Should Notion be disconnected that run, the skill says so and delivers the visual artifact.

Under `canva`, the table cannot survive as a table. A Canva Doc takes only headings, paragraphs, bold, italics and lists, so each row becomes one line of a list, and charts, images and links are dropped.

Finally, `best for skill` lets the skill judge the deliverable. Output that works as a dashboard or screen renders as an artifact, while output to be submitted, printed or edited elsewhere uses the document format the skill already names.